**Q: New to this. My Airwallex account comes back with a legal name that isn't what I call my business. I'm thinking that alone doesn't prove the wrong account is connected. Correct?**

A: Correct. The invoice-chase skill in Anthropic's small-business plugin notes that Airwallex's `get_account_details` tool can return a legal name that does not match the owner's business while the account nickname does match. The skill therefore tells Claude to confirm the account by its nickname or its identifiers before treating it as the wrong account. It also says not to stop the run on the legal name alone, so a mismatch in that one field is not grounds for halting the invoice chase.